Approvals control whether Claude pauses before acting in a connected tool. Depending on the user's permission setting, Claude asks for approval before an action such as saving a draft or changing a record. Scheduled tasks are an exception to watch: they have their own approval mode, and a new scheduled task may be set to act without asking. After creating one, open it and check its mode.